**Q: Quick one: how is the finished datapack-builder workbook named, and where does it end up?**

The datapack-builder skill, which sits in the investment-banking plugin of Anthropic's financial-services GitHub repository, fixes the filename convention in its final delivery checklist:

```
CompanyName_DataPack_YYYY-MM-DD.xlsx
```

The name combines the company name, the word DataPack and the date written as year, month and day. Under the checklist's final output items, the Excel file must be saved to outputs with that naming convention, and all quality control checks must have passed. The skill says to complete this checklist before delivering the data pack.